**Q: Our services all run on AWS. Can I use one broad AWS wildcard in `allowed_hosts` for the self-hosted Agent Proxy and be done?**

Avoid that. In the proxy's secrets file, `allowed_hosts` decides where an entry's secret may go. A wildcard that covers all of AWS also covers endpoints run by other AWS customers, for example their API Gateway or S3 website hosts.

Exact hosts can be shared as well. On `storage.googleapis.com`, anyone can own a bucket.

Give each entry the narrowest list of hosts it needs. Anyone who can edit your organization's saved credentials can have an entry's secret sent to every host on its list, so keep in the file only secrets you'd trust to all of those people.